**Batch job floods our traces with Claude spans**

*So here's my situation. One .NET process runs both our web requests and a nightly job, each with its own `AnthropicClient`. The nightly job produces a pile of spans that nobody reads. Must I drop the Anthropic source from the tracer provider and lose the web spans too?*

No, you can keep the source registered. The Anthropic C# SDK lets you turn OpenTelemetry spans off for one client by constructing it with `OpenTelemetry = false`:

```csharp
AnthropicClient client = new();                                // web requests
AnthropicClient quietClient = new() { OpenTelemetry = false }; // nightly job
```

Run the nightly job through `quietClient`. The setting applies to that one client, so the web client's spans keep going to any tracer provider that adds `com.anthropic.sdk.csharp*` with `AddSource`.